**Seeing an organization's total spend in US dollars**

An organization that wants its Claude spend for a date range, in USD and split by a dimension like model, needs a report that does not drop cost just because no seat user is tied to it. The Claude API provides one that counts every cost, attributable to a seat user or not. It is the beta endpoint named Get Cost By Dimension, at `GET /v1/organizations/analytics/cost`.